Claude Mythos 5.2, Claude Mythos 5.1, and Claude Mythos 5 support async tools in Claude Managed Agents, the beta feature that lets an agent continue while its tool calls run. That support covers the Claude API and Claude Models on Google Cloud (Anthropic managed). The three Mythos models are not listed for async tools on Claude Platform on AWS, and their absence is the only difference between the platforms' model lists.